**One call to summarize an institution, funder or topic**

How much was published each year and of what type? What portion is open access, and what portion falls in the top 10% most cited? Which fields are strongest, and which countries and institutions are the top collaborators? A single call covers all of these measures, whether the subject is an institution, a funder or a topic. Claude makes that call through the OpenAlex connector, which queries the OpenAlex index of scholarly research.